**If aia-generation recommends approval and lists mitigations, can we treat the deployment as signed off and the fixes as specified?**

No on both counts. The aia-generation skill, which drafts AI impact assessments in the ai-governance-legal plugin of Anthropic's claude-for-legal repository, states that it doesn't approve the deployment. A human signs the assessment. The skill also doesn't design the mitigations. Its role is to describe what needs mitigating, and engineering designs the fix. After the draft arrives, two jobs remain with people: someone has to review and sign the assessment, and the engineering team has to work out how each identified risk will be addressed.